# Questions and answers: Claude Code plugin warnings and load errors

**Why does `claude plugin validate` warn about my hook's command?**
One cause is quoting. In a hooks file, a shell-form command (one passed to a shell as a string) that leaves a path variable such as `${CLAUDE_PLUGIN_ROOT}` outside quotes draws a warning. Hooks with `shell` set to `"powershell"` are exempt. For other hooks, write the variable inside double quotes.

**Why does it warn about `CLAUDE.md`?**
A `CLAUDE.md` at the plugin root never enters Claude's context, so the validator flags it. Instructions that should load into context belong in a skill.

**What does `not yet supported in a marketplace entry` mean?**
An error like this appears in the `/plugin` **Errors** tab for a plugin without a `plugin.json`. In that situation the marketplace entry, the plugin's listing in a marketplace, is the manifest no matter what its `strict` field says. The entry's `hooks` field was given as a file path or an array; rewrite it as an inline object.

**What causes `Plugin <name> has conflicting manifests`?**
Three things are true together: the plugin has its own `plugin.json`, the marketplace entry sets `strict: false`, and the entry declares at least one of `commands`, `agents`, `skills`, `hooks`, `outputStyles`, or `themes`. The plugin doesn't load. Remove those fields from the entry, or leave `strict` at its default of `true`, which lets the entry contribute components.